Every Monday, a podcast producer pastes the same page of notes into her scripting assistant: recurring guests, running jokes, topics already covered. The developer who built the assistant on the Claude API wants those notes to carry over and to change as the show changes.

The memory tool does this. It gives Claude a directory of memory files that persist from one session to the next. Claude can create a file, read it, update it when a detail changes, and delete it once it is obsolete. Knowledge accumulates in the files, so it doesn't all have to sit in the context window. The tool is available on all Claude 4 and later models and is added with one entry in `tools`:

```json
{"type": "memory_20250818", "name": "memory"}
```

The developer also writes a handler, because the application carries out the file operations that Claude requests.